**Q: I requested my Claude export on Monday, got busy, and tried the emailed link on Wednesday. It's dead. Have I lost my chance?**

In most cases, no. Download links for Claude data exports last 24 hours from the time they're created, so yours had expired by Wednesday. Repeat the export from Settings > Privacy on the web app or Claude Desktop and a fresh link will be emailed to you. Download the file as soon as it arrives, because a link may work only a single time.

There is one exception. When the link was sent because your personal account closed, repeating the export isn't possible. In that situation, contact Support soon, since the export can't be resent after the account's data is deleted.